**Q: I'd like a weekly human review of what our Claude Managed Agents agents have been remembering. Possible without running a session?**

Yes. Memory stores (beta) can be viewed and edited directly through the API, which supports review workflows, fixing bad memories and seeding a store before any session runs. Start by listing in Python:

```python
page = client.beta.memory_stores.memories.list(
    store.id,
    path_prefix="/",
)
for item in page.data:
    print(item.type, item.path)
```

Every item in `data` has a `type` and a `path`, and results come back in a stable, server-defined order. If you set beta headers by hand, memory store calls use `agent-memory-2026-07-22`; sending it together with `managed-agents-2026-04-01` returns a `400`. On Amazon Bedrock, send `managed-agents-2026-04-01` instead.